Ingrid's TypeScript Model Context Protocol (MCP) server crashed when a client sent a number where an optional add-on's settings should have held a list. Her code had passed the value along unchecked.

The settings came from an MCP extension, an optional addition to the specification advertised in the `extensions` capability map. SEP-2133 (Final, created 2025-01-21) says clients and servers SHOULD treat any new fields or data introduced by an extension as untrusted and SHOULD comprehensively validate them. She can check the shape before use:

```typescript
const mimeTypes = clientCapabilities?.extensions?.[
  "io.modelcontextprotocol/ui"
]?.mimeTypes;

const hasUISupport =
  Array.isArray(mimeTypes) &&
  mimeTypes.includes("text/html;profile=mcp-app");

if (hasUISupport) {
  // Register tools with UI features
} else {
  // Register text-only fallback
}
```

This check covers one field, and every other field the extension introduces deserves validation too. The recommendation applies equally to clients reading server data. SEP-2133 is a historical record, and the current specification is authoritative.